`running`, `idle`, `rescheduling` and `terminated` are the four values of a thread's `status` in Claude Managed Agents (beta), where a thread is one agent's event stream inside a session. The session's own status is built from these values. Whenever at least one thread is `running`, `session.status` is `running` as well, whatever state the other threads are in. To learn which thread is the active one, list them with `GET /v1/sessions/{sid}/threads`.